# Common mistakes in Docker Compose upgrades of self-hosted Claude Managed Agents

An upgrade on Docker Compose involves two directories, the old one and the new one. The preparation commands extract the release with `tar`, run `keep-names.sh` to record database and volume names in `.env`, and copy files with `cp`.

**Retrying without saving edits.** Each run of the preparation commands overwrites the new `.env` and `compose.config.yaml`. Save your changes to those files first, then retry in the same terminal.

**Rerunning everything after any error.** A full rerun is right only when `tar` failed and you fixed the cause. After a `keep-names.sh` or `cp` failure, follow the error's instructions and repeat just those two commands from the old directory. Extracting the archive a second time would wipe out any fix made to the new `docker-compose.yml`.

**Typing in the missing variable.** The error `required variable CMA_PG_USER is missing a value` means that `.env` lacks your database and volume names, and running `keep-names.sh` again is the remedy. Adding `CMA_PG_USER` alone, or a wrong volume name, brings the stack up on an empty database. During an upgrade, add names by hand only if the script's error asks for them, and put them in the old `.env`.

**Forgetting the settings file.** If the script failed or never ran the first time, copy your settings from the old directory as well:

```bash
cp compose.config.yaml "<new-directory>/"
```

Otherwise the server starts on default settings and gives no warning.

**Keeping a setting that the release doesn't have.** A log line such as `'server' has invalid keys: {setting}` names a setting unknown to the release being started. Delete it and run the same command again.